**Q: The Claude Console refused our bucket during EFS setup. Should I just spin up another one and connect that?**

Contact your Anthropic account team before you connect a different bucket. With Enterprise Frontier Safeguards (EFS, beta) on Claude Models on Google Cloud (Anthropic managed), bucket choices are hard to reverse. Once a workspace uses your Cloud Storage bucket, that bucket is tied to the organization and its storage destination can't be deleted. Treat the tie as permanent.

Two other moments also call for the account team first. One is when you want to move to another bucket. The other is when the Console doesn't show the **Safety Case and Transcript storage** setting, in which case you should get in touch before you save.